A commit titled "reuse the long prompt to save money" landed in a veterinary clinic's appointment bot last spring. Nobody has checked since whether any reuse happens, and the ticket is marked done.

The commit concerns prompt caching on the Claude API, and a cost profile examines it from two sides. In the code, look for existing `cache_control` breakpoints, the markers that set up caching in a request. In real usage, see what two fields report in practice: `cache_read_input_tokens` for input read from the cache, and `cache_creation_input_tokens` for input written to it.

A breakpoint shows only intent, while the fields show the result. Comparing `cache_read_input_tokens` against uncached input gives the real cache hit rate. If the bot already logs `response.usage` per request, a representative day's worth answers the question at no API cost. If it doesn't, adding that logging is a worthwhile change.